**Writing the help article about a hidden label**

Customers of a knitting pattern shop have noticed that their stitch charts contain an embedded label, and the developer needs accurate wording for a help page. The charts are PNG files that Claude draws with the code execution tool on the Claude API, downloaded through the Files API.

The label is a C2PA Content Credential: a cryptographically signed manifest stored in the file's metadata. The help page can list what it holds:

- the issuer, which is Anthropic
- a timestamp
- the action description "Claude provided this file at the request of a user and may have created or modified the file contents."

The manifest records nothing about the developer, the shop's organization, or the request. A customer who inspects a chart will therefore see neither the shop's name nor the prompt that described the sweater.